A sales development rep at a logistics software company has a group of warm leads and wants them moved into outreach, with a record of what happened to each person afterward. The contact-actions skill handles that job. It belongs to the partner-built Common Room plugin in Anthropic's anthropics/knowledge-work-plugins repository on GitHub, which connects Claude to Common Room's MCP server. The skill works on a set of contacts, which can be named people, a segment, a filter, or everyone showing a given signal. It builds and cleans that audience and previews it. Then it enrolls the contacts in a sequence or Salesforce campaign, adds them to a call list, or exports them to the CRM, and it reports results for every contact. If the rep comes back later wondering how a previous batch turned out, the same skill checks earlier runs.